# How to write and reuse prompts in Claude Code

Claude Code has shortcuts for pointing at files, recalling earlier prompts and discarding a draft. The exact keys vary slightly by terminal and IDE.

**1. Name the code you mean.** Type `@` and then a path to reference it in the prompt. The path can be a single file or a whole directory:

```text
Explain how @src/auth/login.ts handles expired sessions
Which files in @tests/ cover this logic?
```

The first prompt refers to one file, and the second refers to a folder.

**2. Browse earlier prompts with the arrows.** The **↑** and **↓** keys scroll through your prompt history. They suit a prompt that you sent a moment ago and can reach in a few presses.

**3. Search when the prompt is further back.** **Ctrl + R** begins a reverse search through the same prompt history. Choose it when you remember part of what you wrote but not how long ago you wrote it. Someone who asked about `login.ts` thirty prompts earlier can search for it and skip the long scroll.

**4. Abandon a draft carefully.** **Ctrl + C** cancels whatever input you currently have. The same key behaves differently when the prompt is empty: in that case it exits Claude Code. Check that there is input to cancel before pressing it, and remember that pressing it again on a blank prompt ends the session, meaning that run of `claude` in the directory.